**Who said what: three HubSpot voices on Claude**

The Claude Platform case study on HubSpot quotes one person each from customer success, engineering and marketing. Their remarks are personal accounts and opinions, so each belongs with its speaker.

**Sarah Caruthers, Senior Customer Success Manager.** Caruthers described a limit on her time before Claude. Creating personalized content for a single customer took her an hour, maybe more, which meant she kept that effort for key customers and could not spread it over her full book of business. HubSpot's customer success managers, who once spent hours on personalized follow-ups, now generate them with Claude in minutes.

**Francesco Signoretti, Engineering Lead, Developer Experience AI team.** Signoretti compared two models directly: "I've seen Claude Sonnet 4.5 asking for four pieces of information at the same time, whereas Claude Sonnet 4 was more sequential in the way it asked for information." He continued, "That allowed us to speed up the development process even further." Separately, he noted that an intern who had recently joined his team shipped updates to production much quicker compared with his own arrival at HubSpot four years earlier. He credited Claude Code with helping him become a better engineer, and he expects AI's evolution to make his role more creative, freeing time for system design and for understanding ideal user workflows.

**Kipp Bodnar, Chief Marketing Officer.** Bodnar's best-known line in the study is, "One of the things we love about Claude is that it has really good taste, and marketing's all about taste." Speaking of Claude models in general, he said they have always been very strong at writing, both code and prose.